An auction house's cataloguing tool resends refused lot descriptions to a second Claude model. The engineer wants an automated check that the retry got its caching discount, and is unsure which numbers in the response to compare.

With fallback credit, the Claude Platform beta enabled by `fallback-credit-2026-07-01`, the discount shows up as a shift between two fields in the retry's `usage`. `cache_creation_input_tokens` is lower than it would otherwise be, and `cache_read_input_tokens` is higher by exactly the same amount. Tokens that would have been billed as cache writes are counted as cache reads instead. The engineer's check should read those two fields together. It should also tolerate no shift at all, because the amount can be zero on a redeemed token, such as when the second model's cache already holds the prompt.